**Stopping or checking an MCP task in the cloud**

An MCP task is a long-running Model Context Protocol tool call that runs as a job on the server. In a Claude Code cloud session or a claude.ai chat, you check or stop one by asking Claude in the session or chat that started it, for example `stop the export task`. A claude.ai chat on a computer may also show **Stop** when you hover over the originating tool call. Neither method guarantees the job ends, so have Claude check afterward. If it's still running, look for cancellation in the server's other tools or in the service running it.